A company's internal gateway forwards prompts from many teams to different Claude models. Its maintainer wants to add an option for trading thoroughness against token use, and needs an allowlist of model IDs where the option is valid.

The option is the effort parameter, a stable feature set through `output_config.effort` in the Messages API. These models support it:

- Fable: `claude-fable-5-2`, `claude-fable-5-1`, `claude-fable-5`
- Mythos: `claude-mythos-5-2`, `claude-mythos-5-1`, `claude-mythos-5`, `claude-mythos-preview`
- Opus: `claude-opus-5-6`, `claude-opus-5-5`, `claude-opus-5`, `claude-opus-4-8`, `claude-opus-4-7`, `claude-opus-4-6`, `claude-opus-4-5-20251101`
- Sonnet: `claude-sonnet-5-6`, `claude-sonnet-5-5`, `claude-sonnet-5`, `claude-sonnet-4-6`
- Haiku: `claude-haiku-5-5`

The gateway can attach an effort value when a request targets one of these nineteen IDs and leave it off for any other model. Supporting the parameter doesn't mean supporting every level, so the maintainer should check the `xhigh` and `max` levels separately. For example, `claude-opus-4-6` accepts `max` but not `xhigh`.